**Q: Design plugin installed. How do I run research synthesis?**

Type the slash command and follow it with your material. The skill file in Anthropic's anthropics/knowledge-work-plugins repository gives the usage as:

```
/research-synthesis $ARGUMENTS
```

Here `$ARGUMENTS` stands for whatever you supply after the command name. The skill's front matter carries a hint describing what belongs there:

```
argument-hint: "<research data, transcripts, or survey results>"
```

So the argument is the research itself. According to the Design plugin's README, its commands work standalone with your own input, which means `/research-synthesis` can run without any connected tools.